**One MCP operation in my Claude Code plugin is expensive, and several later steps need its output. Is there a recommended way to avoid calling it again and again?**

Cache the result. The tool-usage guide in the mcp-integration skill of Anthropic's plugin-dev toolkit recommends calling an expensive MCP (Model Context Protocol) operation, storing its results in a variable, and using those cached results for subsequent operations. The condition for fetching again is that the data has changed. The guide's example uses an analyze tool:

```markdown
Steps:
1. Call expensive MCP operation: mcp__plugin_api_server__analyze
2. Store results in variable for reuse
3. Use cached results for subsequent operations
4. Only re-fetch if data changes
```